**My understanding is that Pensive compared several models before settling on Claude, and that Claude runs most of the product but not necessarily all of it. Correct?**

Yes, on both counts. Pensive, which makes AI teaching assistants for higher education, evaluated multiple AI models and, according to Anthropic's case study on the company, uses Claude for the majority of its product features. The choice rested on how Claude performed in educational contexts. Co-founder Yoonseok Yang summed up the comparison this way: "Claude is consistently the most accurate and reliable model in quality and cost." That statement is Yang's own assessment from Pensive's experience, and it names both quality and cost as the grounds.